An IT administrator at a logistics firm is scripting an inventory of what Claude can use in the company's Slack channels. She fetches one configuration package by its identifier, but the reply says nothing about which code repositories or outside hosts it opens up.

That is expected. In the beta Organization API, a Claude Tag Bundle is what gets attached to Slack channels and workspaces, and Get Bundle returns the Bundle without what it grants:

```
GET /v1/organizations/claude_tag/bundles/{bundle_id}
```

Her script needs four more calls. Get Bundle Plugins returns the Plugins, Get Bundle Repositories the repositories, List Bundle Credentials the credentials (without any secret), and List Bundle Domains the domains:

```
GET /v1/organizations/claude_tag/bundles/{bundle_id}/plugins
GET /v1/organizations/claude_tag/bundles/{bundle_id}/repositories
GET /v1/organizations/claude_tag/bundles/{bundle_id}/credentials
GET /v1/organizations/claude_tag/bundles/{bundle_id}/domains
```